**What's the shortest path from one working MCP tunnel VM to a replica?**

Copy, export, start. Every replica of a Docker Compose deployment of MCP tunnels on Claude Platform (research preview) works with the same tunnel token and the same certificates, so nothing has to be issued per host. Copy the `mcp-tunnel/` directory to the new VM, then run this inside it:

```bash
export TUNNEL_TOKEN=$(sudo cat data/tunnel-token)
docker compose up -d
```

That export is for the programmatic access flow. If you installed manually, set `TUNNEL_TOKEN` to the value copied from the Claude Console instead. The variable has no default in the compose file, so each host needs it set, and set again after a reboot or in a new shell.